**Publishing ACME Analytics as a remote MCP server**

Suppose a business intelligence platform serves Model Context Protocol (MCP) traffic over Streamable HTTP at the public address `https://analytics.example.com/mcp` and wants version 2.0.0 listed as `com.example/acme-analytics`. A short file following the 2025-12-11 schema, with one `remotes` entry, describes it for the MCP Registry (in preview). That file is `server.json`:

```json
{"$schema": "https://static.modelcontextprotocol.io/schemas/2025-12-11/server.schema.json", "name": "com.example/acme-analytics", "title": "ACME Analytics", "description": "Real-time business intelligence and reporting platform", "version": "2.0.0", "remotes": [{"type": "streamable-http", "url": "https://analytics.example.com/mcp"}]}
```